**Official and self-hosted MCP servers over SSE**

Developers who want a Claude Code plugin to use a hosted Model Context Protocol (MCP) server with Server-Sent Events (SSE) can connect to an official service or run one themselves. Running one means deploying the MCP server and exposing it through HTTPS and SSE. As its example of an official service, the mcp-integration reference in the plugin-dev plugin names GitHub, at the address `https://mcp.github.com/sse`.